The Restream live streaming plugin for Claude has three tools for recordings and stored files:

```
list_user_recordings
get_recording_download_url
list_user_storage_files
```

By their names, the first lists a user's recordings, the second gets a download URL for a recording, and the third lists the files in a user's storage. Event recordings and stored videos are also two of the inputs that the plugin can turn into shareable clips.